A community forum is adding an assistant that summarizes threads. Its tool fetches posts that strangers wrote, some of which contain shell commands and Python fragments. The developer plans to let Claude fetch many threads from one script and asks whether the posts can be passed along unchecked.

With programmatic tool calling on the Claude API, Claude's code runs in a code execution container (`code_execution_20260120` or later) and receives each user-defined tool's result as a string. Nothing limits what that string says: it may include code snippets or executable commands that the execution environment might process. If such output is interpreted or run as code, it becomes a code injection risk.

The forum developer should validate the tool's results before they are used. The same care applies to any programmatically called tool that returns data from external sources or accepts user input.